A guitar teacher wants to pass sheet music to a pupil through the message panel during a video lesson. The developer adding an attach button wonders whether he can assume that sending files is always available.

He should check first. In the Zoom Video SDK for Web, an app should call `chatClient.isFileTransferEnabled()` before sending files in chat, where `chatClient` is the object returned by `client.getChatClient()`. The chat guide in the partner-built Zoom plugin (anthropics/knowledge-work-plugins repository) lists this check among its key points, and its `ChatManager` class applies it at the start of `sendFile`:

```javascript
async sendFile(file, receiverId) {
  if (!this.chatClient.isFileTransferEnabled()) {
    throw new Error('File transfer is disabled');
  }

  const settings = this.chatClient.getFileTransferSetting();
  if (file.size > settings.maxFileSize) {
    throw new Error(`File too large. Max: ${settings.maxFileSize} bytes`);
  }

  return await this.chatClient.sendFile(file, receiverId);
}
```

When file transfer is off, the method throws before any upload is attempted.